An architect named Tomasz is setting up two workspaces in Claude on his firm's Team plan. One holds the house style for client proposals, which the whole office should use. The other holds early sketches of a bid that only two partners are working on.

Claude's project visibility setting handles both cases. When someone creates a classic project on a Team or Enterprise plan, they choose between two initial options. Public means everyone in the organization can view and use the project. Private means only invited members can view and use it. Tomasz picks Public for the proposal style project and Private for the bid, then invites the partners to the second one. This assumes his admins have left public projects and project sharing enabled, since either can be turned off. Projects in the new beta version can't be shared at all.